Before sketching an add-on for the Model Context Protocol (MCP), Adaeze, an open-source contributor, wants background on add-ons in general. She has found proposals for individual ones, but she is looking for the proposals about the mechanism itself and its lifecycle.

Two Specification Enhancement Proposals (SEPs), the documents used to propose major MCP changes, cover extensions as a subject. SEP-2133, "Extensions", is a Standards Track proposal created 2025-01-21. SEP-3392, "Extension Lifecycle", is a Process proposal created 2026-09-25. Both have status Final, which means finalized with the reference implementation complete.

Neither is typed Extensions Track, so scanning the SEP index only for that label would miss them; that type is carried by proposals such as SEP-2640, "Skills Extension". Adaeze can read the two she needs on the MCP docs site at `/seps/2133` and `/seps/3392`.